After an episode outline is settled, a podcast production tool only needs quick show-note edits from Claude Sonnet 5.6. Later, when a producer asks to restructure the whole season, it needs careful work again. The developer wants a way to turn that dial inside one running chat.

Claude Platform offers per-message effort, in beta, and the change takes three steps:

1. Put a message with `role: "system"` into `messages`. Its `content` is empty, and its `output_config.effort` holds the new level.
2. Send the beta header `mid-conversation-output-config-2026-07-01`.
3. Do not touch the top-level `output_config.effort` of the request.

The message that raises the level for the season rework reads:

```json
{"role": "system", "content": [], "output_config": {"effort": "high"}}
```

Because the top-level value is the same as before, the cached prefix of the conversation continues to match.